**Moving a workload to Claude Haiku 5.5. Can I keep server-side fallback for refused requests?**

No. Server-side fallback, the beta option where the Claude API retries on another model inside one request, doesn't work on Claude Haiku 5.5. Two approaches remain when a safety classifier returns `stop_reason: "refusal"`. Client-side fallback is a beta setting on the SDK client, and each retry is another request. The alternative is your own retry, which you write yourself.

A Claude Haiku 5.5 refusal also comes with no fallback credit. That credit is what your own retry would otherwise redeem to avoid paying for a second cache write, so retry logic for this model has nothing to redeem.